At a museum kiosk, visitors type a question about an exhibit and an agent answers. The developer's first version submits the question and then starts listening, which leaves a gap where events go unheard. A Claude Managed Agents event stream delivers only what happens after it opens, so the order must be reversed. This is the stream-first pattern: open the stream, send the `user.message` inside the `with` block while the stream is live, and iterate afterwards. In the Python SDK:

```python
with client.beta.sessions.events.stream(
    session_id=session.id,
) as stream:
    client.beta.sessions.events.send(
        session_id=session.id,
        events=[{"type": "user.message", "content": [{"type": "text", "text": "Who painted this?"}]}],
    )
    for event in stream:
        ...  # process events
```

The send call goes between opening and looping, so the listener already exists when the agent begins. The kiosk still reconnects if the stream drops before the turn is over.